**The switch under Review in Claude Ship settings**

The switch under **Review**, in **Organization settings > Claude Ship** on claude.ai, controls Claude Code Review for the Claude organization as a whole. Turning it off turns off Code Review for everything. The repository list stays, so an Owner or Claude Ship admin can turn the switch back on later. Even with it off, a Claude Approvals policy can start billed reviews; stopping those means changing the policy or turning off Approvals.